**Q: If I use a limit reset in Claude on a Wednesday, does Wednesday become my new weekly reset day?**

It doesn't. A Claude limit reset, the occasional offer for eligible plans that restores usage, leaves your weekly schedule alone. Your weekly limits go on resetting on their usual day and at their usual time, whichever day you use the offer. This holds for all three types: the five-hour reset, the weekly reset, and the Fable limit reset. A weekly reset, for instance, refills your weekly usage limit immediately, and the regular weekly reset still arrives when it was already due.